**`nextCursor` in MCP list responses**

`nextCursor` is an optional field in a Model Context Protocol (MCP) list response, included when more results exist beyond the current page. Under the 2026-07-28 specification, pagination starts with the server's response, which carries the current page of results together with this field. Its value is a cursor, an opaque string token for a position in the result set.

```json
{
  "resources": [...],
  "nextCursor": "eyJwYWdlIjogM30="
}
```

The excerpt shows part of the response's `result` object.